**Q: Can I use `/goal` or `/loop` in Claude Code to run my test suite every night while nothing is open?**

Those aren't the right tools for that. `/goal`, `/loop` and Stop hooks are all ways of keeping the current session running between prompts: `/goal` continues until a completion condition resolves, `/loop` repeats on a time interval, and a Stop hook lets your own script or prompt decide when to stop. For work that should happen independent of any open session, such as nightly tests or morning triage, schedule it instead. Claude Code offers cloud scheduled tasks and Desktop scheduled tasks for that purpose.